A `vault_credential.refresh_failed` webhook event tells you that a stored `mcp_oauth` credential in Claude Managed Agents (beta) could not be refreshed. The next step is finding the cause, because different error types call for different actions. Run the validation call on that credential, shown here in Python:

```python
validation = client.beta.vaults.credentials.mcp_oauth_validate(
    credential.id,
    vault_id=vault.id,
)
```

TypeScript names the method `mcpOAuthValidate`, on `client.beta.vaults.credentials`. Over HTTP, the request is `POST /v1/vaults/{vault_id}/credentials/{credential_id}/mcp_oauth_validate`.